**An event vanished after the endpoint said OK**

Fatima's webhook service replied with success as soon as a request arrived and held the event in memory for the agent. A deploy restarted the process, and one incident never reached the agent. The MCP server did not resend it.

In the Model Context Protocol Events Extension (SEP-3415, created 2026-10-05, status Final), a `2xx` response tells the server that the event has been accepted and need not be retried. An endpoint therefore SHOULD NOT return `2xx` until it has durably persisted or forwarded the event.

At-least-once delivery in webhook mode holds between server and endpoint only, and reaching the agent depends on the endpoint keeping that contract. After an acknowledged event is lost, recovery rests on the client's last persisted `cursor` (its saved resume position), which may predate the lost event. Fatima now writes each event to durable storage first and responds afterward.